At a design agency with a Team subscription, a web developer hears that Claude Fable 5.2 can now produce output more quickly. She asks the office manager whether she can simply start using it and how it gets paid for.

The feature is Fast mode, which Anthropic announced for Claude Fable 5.2 on November 9, 2026, and which speeds up output by as much as 2.5 times. On subscription plans it runs on usage credits, and a Team or Enterprise Owner has to turn it on first. So the developer's first step is to ask the agency's Team Owner to enable it. Once that is done, she can run `/fast` while using Fable 5.2 in Claude Code 2.1.321 or later, and her Fast mode use draws on usage credits.